**Claude for Healthcare: experimental status**

Claude for Healthcare, Anthropic's plugin in the anthropics/healthcare GitHub repository, carries an "Experimental" label at the top of its README. Everything in the plugin is described there as under active development and provided as-is for evaluation against test or sandbox systems. The notice adds three limits: the plugin is not validated for clinical use, it is not a medical device, and it should not drive patient-care or coverage decisions without qualified human review.